Priya administers a Claude Enterprise organization for a logistics firm. Every quarter she clicks through roles one by one and copies what each can do into a spreadsheet. She wants a script to fetch that list instead.

The Claude API's List RBAC Role Permissions endpoint does this: it lists the permissions that one RBAC Role grants. She sends a GET request with the role's ID placed in the URL path:

```
GET https://api.anthropic.com/v1/organizations/rbac_roles/$RBAC_ROLE_ID/permissions
```

Here `$RBAC_ROLE_ID` stands for the `rbac_role_id` path parameter, a string. If no role has that ID, the call returns HTTP 404 with the error code `rbac_role_not_found`. The RBAC Roles API is available to Claude Enterprise organizations only, so Priya's organization qualifies, while organizations of other types cannot use it.